**Q: Something seems broken. Since my `/eval-builder` set got bigger, Claude Code shows only totals for some of the pull requests. Where did the details go?**

That behavior is intended. When the test set reaches 20 pull requests that introduced a bug, the eval keeps about a third of the set as a final check, and for that third you see total scores only.

The held-back portion answers a question the rest can't: does a `REVIEW.md` rule also help `/code-review` on bugs you didn't write the rule for? Look at those totals when you judge whether a rule generalizes.

`/eval-builder`, which tests `/code-review` against your repository's past bugs, is in public beta. It requires a Claude subscription and Claude Code v2.1.346 or later.